Three seconds is the backoff that applies when the Minecraft server in the Agent Battle ("Claude Plays Minecraft") workshop restarts. No manual step is needed to bring the player back into the world, because reconnection is automatic. This behavior belongs to the workshop's Layer 1 bot server, the mineflayer bot found under `agent-battle/bot` in anthropics/cwc-workshops.